Having read through the helper Claude built for his bakery's supplier orders, Yusuf thinks the instructions look right. He still wants proof that it behaves properly before Monday's order goes out.

The helper is a plugin made with **Create with Claude**, and a plugin packages skills, commands, and connectors. The way to test one is to try it on a real request. Yusuf starts a chat, or a Cowork task if he is in the Claude desktop app, and sends the kind of request the plugin is for, such as asking for this week's flour and butter order. He then checks that Claude follows the plugin's skills. Signing in to any bundled connector from the plugin's page comes before this test.